# The Usage and Cost Analytics API by the numbers

The limits below apply to the beta Usage and Cost Analytics API. The last column describes the legacy Usage and Cost API where it differs.

| Number | Meaning | Legacy behavior |
| --- | --- | --- |
| 31 days | Longest span of one request | Any range, paged forward by bucket |
| 456 days | Furthest back `starting_at` may reach | Any range |
| January 1, 2026 | Earliest allowed `starting_at` | Any range |
| 1 to 1,000 | Allowed `limit`, in rows per page | `limit` counted time buckets |
| 20 | Default `limit` | |
| 4 hours | Typical refresh delay | About 30 minutes for usage, daily for cost |
| 24 hours | How long a refresh can take | |
| 6 | Decimal places in cost `amount`, as in `"123.450000"` | `"123.45"` |

Three of these deserve comment. The span limit means a 60-day analysis must be split into at least two requests.

Because `limit` counts rows, the number of days no longer predicts the number of pages. A daily report grouped by model has a row for each day and model pair with data, so the page count follows those combinations.

The refresh delays are not a promise of finality. Values can change later, and a month has no fixed date after which its figures are final.

The cost endpoint gained more than decimals. It accepts every filter along with `1m` and `1h` buckets, and it reports the actual `service_tier` where the legacy cost report showed only `standard` or `batch`. It also adds `list_amount`, the cost at list prices, and `requests`. Amounts are expressed in cents.